**Q: How fast did Anthropic get a first version of its CLUE security platform working, and what did they build it with?**

Anthropic's Detection Platform Engineering team built CLUE (Claude Looks Up Evidence), a detection and response platform, with Claude Code. A proof of concept was running in a day. Design documentation, development steps and implementation were finished within a week, although Anthropic describes the building of CLUE overall as taking place over several months. The shortened development timeline let the team build the system in addition to handling its day-to-day work. Technical lead Jackie Bow recalled, "So much of what we built was us talking to Claude Code," and called it "both a design partner and collaborator."